**`dontAsk` mode in Claude Desktop's mode selector**

`dontAsk` is a Claude Code permission mode that the Code tab's mode selector lists for a new local, SSH, or WSL session when `permissions.defaultMode` is set to `dontAsk` in one of three places: server-managed settings, your computer's managed settings, or, for a local session, `~/.claude/settings.json`. On Windows, keep WSL sessions on before adding a managed settings file. Version minimums apply: Claude Desktop v18.57950.0 or later in a WSL session, and v5.11492.0 or later with a third-party provider.